**Did Anthropic's DevRel team write the code of conduct for claude-code-playground from scratch?**

No. The Code of Conduct in Anthropic's GitHub repository anthropics/claude-code-playground, kept in the file `CODE_OF_CONDUCT.md`, is adapted from the Contributor Covenant, version 2.1. Its attribution gives the address of that version as https://www.contributor-covenant.org/version/2/1/code_of_conduct.html and links the Contributor Covenant homepage at https://www.contributor-covenant.org. The file's title reflects the origin too: it is headed "Contributor Covenant Code of Conduct". The repository itself is a playground of Claude Code setups, skills and demos maintained by the Anthropic DevRel team, and its README says it is not an official Anthropic product.